**Calling Delete Plugin with curl**

Delete Plugin, the Claude API's Plugins API endpoint for Claude Enterprise organizations, permanently removes a Plugin and all its versions. In curl the call looks like this:

```bash
curl https://api.anthropic.com/v1/organizations/plugins/$PLUGIN_ID \
    -X DELETE \
    -H 'anthropic-version: 2026-10-21' \
    -H "Authorization: Bearer $ANTHROPIC_API_KEY"
```

`$PLUGIN_ID` holds the Plugin's ID, and `$ANTHROPIC_API_KEY` must be an Admin API key with the `write:plugins` scope. The key travels as a bearer token in the `Authorization` header.